**I've got a Polar watch, a Withings scale, and I ride on Zwift in winter. Will the athletedata plugin for Claude pick up all of those, or is it just a Garmin thing?**

All three are on the list. The athletedata listing in the Claude marketplace names Garmin, WHOOP, Oura, COROS, Polar, Suunto, Apple Health, Withings, Hevy, intervals.icu, TrainingPeaks, Wahoo, Zwift and MyFitnessPal, and says it connects 30+ more apps beyond those fourteen. The point of linking them, per the listing, is to give Claude one place to read your training and act on it, so your Polar, Withings and Zwift data would sit together.